Renaming or deleting a group through an Enterprise Admin API key changes something that other organizations use too, since linked Claude Enterprise organizations share the groups belonging to their parent organization. Most scopes stay inside the organization a key was created in, but the two that act on groups can go further for this reason. Their names are `read:rbac_groups` and `write:rbac_groups`.